**We're growing fast. Does each person on our Claude Team plan get a personal allowance for the Claude API, and does the total keep climbing as we buy more seats?**

The monthly Claude API credits on a Claude Team plan are shared. Credits for all seats are pooled into one monthly balance for the team, so there is a single figure to watch instead of one per member. That pool is calculated from the seats on your plan, which means more seats can raise it, but only up to a ceiling: the pooled monthly balance is capped at $500. Once your seats add up to that amount, buying more of them won't push the monthly credits above $500.